**I listed two tools in `configs` as enabled, yet the rest still seem available. What did I miss?**

You are probably missing `default_config`. In Claude Managed Agents (beta), an `mcp_toolset` enables every tool that the MCP (Model Context Protocol) server exposes unless you say otherwise, so marking two tools as enabled leaves the others on. Set `default_config.enabled` to `false`, then enable each tool you want:

```json
{
  "type": "mcp_toolset",
  "mcp_server_name": "github",
  "default_config": { "enabled": false },
  "configs": [
    { "name": "get_issue", "enabled": true },
    { "name": "list_issues", "enabled": true }
  ]
}
```

With this entry, only `get_issue` and `list_issues` are enabled from the `github` server.